**Are Claude inference calls Data events or Management events in CloudTrail?**

They are Data events. CloudTrail puts every Claude Platform on AWS IAM action into one of two classes. Data events are high-volume, data-plane operations, and Management events are control-plane operations.

The Data class includes these action groups:

- inference, such as `CreateInference`
- batch
- model
- file
- skill
- user profile
- usage and cost
- Claude Managed Agents actions, apart from vault and webhook actions

Usage and cost actions such as `ListAccountUsage` are account-scoped but still count as Data events. Vault and webhook actions are classified as Management events instead.